A Claude user with several connectors enabled is asked for consent to each integration in a conversation that involves their health records. This requirement keeps sensitive health data from passing to other connectors by accident. Claude also has no link to the records unless the user explicitly turns it on. Both protections come with the HealthEx connector, available in the United States on Pro, Max, and Ultra. For details on how Anthropic collects, uses, and protects this information, users can read its Consumer Health Data Privacy Policy.